During a domain or ID correction, an Owner may report that the correct Claude Enterprise MCP tunnel shows your install's certificate authority (CA) as revoked under **Certificates**. You then replace the setup-created CA. If a wrong tunnel is involved, the later comparison and revocation there aren't based on the replacement CA's value. Both run on the **recorded old fingerprint**, so write it down as part of the replacement.